**Q: I was browsing Anthropic's oncall-kit repo and found `test-fixtures/corpus/threads/INC-2013.md`. Is that a real outage write-up someone committed by accident?**

No. The file is labeled "FICTIONAL — test fixture" in its heading, and it is a made-up incident thread dated 2026-05-10. An alerts bot reports that `mq-depth` is firing, and an engineer named Priya Shah picks it up. She first suspects slow upstream CI, then drops that idea because pipeline durations look normal. She checks the `mq.depth` panel, greps the coordinator logs, and looks at the releases feed for a recent deploy. Her root cause is that a giant PR serialized batches, making the queue grow. The fix is a split batch config, and she resolves the incident 29 minutes later, once metrics are back to baseline.